**Connecting a location to MakeBox MCP or finding a plan**

A user who already has a compatible customer relationship management (CRM) location can be guided through connecting it to MakeBox MCP. A user looking for a MakeBox CRM plan, something sold separately, can be guided through finding one. In the Claude marketplace plugin AI CRM by MakeBox, both kinds of guidance come from the component named `ai-crm-setup`.